**`tunnel-gateway` `v1.0.0`**

`tunnel-gateway` at version `v1.0.0` was the proxy image shipped in release 3.0.0 of the Claude Enterprise MCP tunnel stack on December 15, 2026. Its digest was:

```text
sha256:c146ff0fe686494319ef97252d598165e0ae04f75ab0be15b1639bb4db176593
```

The image version `v1.0.0` differs from the release number 3.0.0 because the release is named after its Helm chart version, while the proxy image carries a version of its own.